**Programmatic tool calling, step by step**

Programmatic tool calling on the Claude API follows a fixed sequence once Claude has written its script:

1. The script starts running in the code execution container.
2. It invokes a tool, and the container pauses.
3. The tool call executes.
4. The result goes back to the running code, not to Claude's context.
5. The script handles the result with normal control flow and may invoke further tools.

When the script finishes, its final output is the only thing that returns to Claude.